# Retrospective: a Claude API cost sprint that had to be redone

This is a hypothetical blameless review of a ticket-routing service that calls the Claude API.

**What happened.** The team ranked its levers by expected savings and started at the top, with a model step-down. Tool search, compaction and code execution followed in the same commit. Cost per task barely moved, one eval case went from pass to fail, and nobody could say which change was responsible.

**Finding 1: rank was used as sequence.** The ranking should have chosen the levers and directed the eval budget. Application runs from free wins (levers such as prompt caching that leave quality unchanged) to effort and budgets, and then to model choice, with one lever in each diff.

**Finding 2: the reference point never moved.** All results were compared with the original baseline. Only the first lever uses that baseline. Each later lever is judged against the last configuration that was kept, by re-running the eval for its traffic class and reading pass rate beside cost per task. A lever that is cheaper and less accurate is reverted, with the reason recorded.

**Finding 3: one case drove the argument.** A single flip may be noise. The team's small eval was adequate for per-lever decisions only with repeated trials. Production cutover calls for around fifty cases and at least five trials per configuration.

**Finding 4: three levers did not suit the workload.** The service had small tool schemas, short loops and no numeric work. Tool search needs schemas large enough to be worth searching, context editing and compaction need long loops, and code execution needs numbers to compute. Anthropic's cookbook example had the same gaps: most levers there failed to earn a place, and the ones nearest on cost each gave back a correct answer.